**`BetaScreenshotResult` and `BetaBrowserNavigateResult`**

`BetaScreenshotResult` and `BetaBrowserNavigateResult` are return types for driver members (browser actions) in the beta browser toolset of Anthropic's Python and TypeScript SDKs. `BetaScreenshotResult` is what both `screenshot` and `zoom` return, and it reaches Claude as one image block. `BetaBrowserNavigateResult` is what `navigate` returns, and Claude reads it as a line of text in this form:

```
Navigated to {url} — {title} (HTTP {status})
```